**Q: My Claude model doesn't run the preserved-thinking check. I shorten old tool results a bit on every turn, and my cache keeps missing. What's the better pattern?**

Prune at natural boundaries instead of continuously. On Claude models without the preserved-thinking check (a check that detects edits to the conversation as sent), client-side pruning works: when a work phase completes, collapse its bulky tool results to one-line extracts. Between prunes, keep the message array byte-identical. Each prune then costs one cold prompt-cache miss, whereas changing earlier messages every turn produces a new miss every turn. Confirm your model's status on Anthropic's Preserved thinking page, because on models that do run the check, the same prune invalidates every later thinking block.